**How each SDK spells `environment_id`**

`environment_id` is the session field that selects the sandbox, the place where a session's tools run, in Claude Managed Agents on Amazon Bedrock (beta). Four SDK languages write the name differently:

| Language | Field name |
| --- | --- |
| Java | `environmentId` |
| PHP | `environmentID` |
| C# | `EnvironmentID` |
| Go | `EnvironmentID` |

Java and PHP differ only in the case of the final letter. Whatever the spelling, the value is the sandbox's Amazon Resource Name (ARN).